To let Claude reach data held in ClinicalTrials.gov, the Claude marketplace on claude.com offers a connector built for that registry. Its marketplace entry carries the title "Clinical Trials" and is summarized as "Access ClinicalTrials.gov data". The full name given in the entry's description is the Clinical Trials Connector, and its stated function is to give Claude access to ClinicalTrials.gov.